**`path_prefix` matches segments, not characters**

`path_prefix` is a parameter for listing memories in a Claude Managed Agents memory store (beta), where each memory is a text document addressed by a path. It selects one directory by comparing whole path segments, and its value has to end in `/`. With the Python call below, `/notes/todo.md` is included, while `/notes-archive/todo.md` is left out because `notes-archive` is a different segment.

```python
page = client.beta.memory_stores.memories.list(
    store.id,
    path_prefix="/notes/",
)
```